**I've been starting every Claude Managed Agents session with `user.message`. For a job that should produce one report, is there something that checks the result and makes the agent fix it?**

Yes, define an outcome. When a session's job is one checkable deliverable, such as an artifact, a report or a PR, the default kickoff is a `user.define_outcome` event instead of `user.message`. You describe the deliverable and supply a rubric, meaning the criteria the work has to meet. The harness grades each iteration against that rubric, and the agent revises until it passes.

In the Python SDK, the event goes through `client.beta.sessions.events.send`, the same call you use for messages, with `description` and `rubric` fields. The optional `max_iterations` field defaults to 3 and allows at most 20. Send the outcome or the message as your kickoff, never both.